Answers come slowly from a bike-share company's help bot, which resends the whole station and pricing guide with each rider's question. The developer plans to have that guide reused between calls, and the team wiki has a row to fill in for every new feature: how it is switched on, which endpoint it applies to, and its listed data-handling status.

The feature is prompt caching, which lets the API resume from a repeated prompt prefix to cut cost and latency. On the Messages API it is enabled with `cache_control`, the easiest form being `"cache_control": {"type": "ephemeral"}` at the top level of the request body.

For data handling, prompt caching is eligible for HIPAA readiness, and the applicable endpoint is `/v1/messages`. It is also eligible for zero data retention on that endpoint, where restrictions apply to Covered Models.